**The agent never sees the key, so is a full-access key okay?**

*We use vault environment variable credentials in Claude Managed Agents, and the sandbox only gets a placeholder. It would be quicker to reuse our broad API key.*

Hiding the value doesn't limit its use. In Managed Agents (beta), the placeholder is replaced by the real key on outbound requests, so the agent can do anything that key allows at the third-party service. If the agent behaves unexpectedly, extra permissions raise the potential damage.

Scope the key to the permissions the agent needs and store that one in the vault. The credential's `allowed_hosts` and `injection_location` settings govern which hosts and request parts receive the secret, while the key's own permissions determine what the agent can do with it.